`AnthropicBeta.CONTEXT_MANAGEMENT_2025_06_27` is the Anthropic Java SDK constant for the beta header that enables context editing on the Claude API. Pass it to `.addBeta()` and send the request through `client.beta().messages()`. In this call, both `MessageCreateParams` and the returned `BetaMessage` come from the beta package `com.anthropic.models.beta.messages`.

```java
import com.anthropic.models.beta.AnthropicBeta;
import com.anthropic.models.beta.messages.BetaMessage;
import com.anthropic.models.beta.messages.MessageCreateParams;
// ...
void main() {
    AnthropicClient client = AnthropicOkHttpClient.fromEnv();

    BetaMessage message = client.beta().messages().create(
        MessageCreateParams.builder()
            .model(Model.CLAUDE_OPUS_5_6)
            .maxTokens(1024L)
            .addBeta(AnthropicBeta.CONTEXT_MANAGEMENT_2025_06_27)
            .addUserMessage("Hello, Claude")
            .build());
}
```